A first test of structured note extraction in Anthropic's experimental Claude for Healthcare plugin can run on bundled material. The prompt "Use clinical-note-extract on the sample PFT case" is the one the skill's README offers for trying it. Among the files that the clinical-note-extract skill includes are a synthetic pulmonology note at `assets/sample-note.md` and the sample schemas `assets/sample-schemas/{pft,ade}.json`, that is, `pft.json` and `ade.json`.